**Choosing between `denyRead`, `ask` and `sandbox.credentials` in Claude Code**

Three sandbox settings guard sensitive paths, and the choice depends on whether sandboxed commands should ever use the path.

**Commands should not read it: `sandbox.filesystem.denyRead`.** This array of path strings suits a credential file that the default read policy would expose, as in `{"sandbox": {"filesystem": {"denyRead": ["~/.pgpass"]}}}`. User, project, local and managed settings all accept it. Left unset, as it is by default, sandboxed commands have the default read access, which already omits common credential locations.

**The credential must stay protected but usable: `sandbox.credentials`.** Pick this when the file has to keep working through the sandbox proxy.

**You want to decide when the need arises: `sandbox.filesystem.ask`.** Available in Claude Code v2.1.354 or later, in any settings file and unset by default, it lists paths you approve before sandboxed commands use them. The prompt comes after Claude finishes responding, provided the blocked command's error names the path.

Before relying on `ask`, consider three limits.

- The entry's location sets what approval grants. From user settings, managed settings or `--settings`, approval gives reads plus writes as with `allowWrite`. From project or local settings, it gives only the access commands would have had without the entry.
- Approval never lifts a denial. Whatever `denyRead`, `denyWrite`, or `Read` and `Edit` deny rules block remains blocked.
- Some access is not gated. Claude's file tools, commands outside the sandbox, and reads permitted by an applied `allowRead` entry at or inside the path go ahead. On Linux and WSL2, the session's starting folder or an added working directory remains readable if it is at or inside the listed path.